**Running a linter on every save in Claude Code**

A team that wants a linter to run whenever Claude saves a file needs something that fires on the save event, independent of what the user requested. Validating input before certain tool calls has the same shape, and so does any automated side effect of Claude's actions. In Claude Code these are jobs for hooks, which fire on events, rather than for request-driven skills.